**Q: We host our plugin marketplace on claude.ai. With `allowManagedPermissionRulesOnly` on, do I also have to list it in `extraKnownMarketplaces` so that its tool pre-approvals keep working in Claude Code?**

You don't. In Claude Code v2.1.284 or later, your organization's claude.ai marketplaces are exempt from `allowManagedPermissionRulesOnly` for `allowed-tools`, the frontmatter field where a plugin's skills and commands pre-approve tools. This covers a marketplace your organization added and a default marketplace that claude.ai hosts itself, with or without an `extraKnownMarketplaces` entry. The condition is that the developer is signed in to that organization. A marketplace made of a member's own uploads isn't exempt, so its plugins can still lead to permission prompts.